**How to block plugin sources in Claude Code with `blockedMarketplaces`**

`blockedMarketplaces` is the managed setting that denies marketplace sources, the repositories, URLs, and paths from which Claude Code fetches plugin catalogs. Its entries use the same source objects as the `strictKnownMarketplaces` allowlist.

1. **Block an owner.** A `github` entry with `untrusted-org/*` denies every marketplace repository under that owner, and the owner's capitalization doesn't matter. Leave out `ref` and `path` to cover all refs and paths.

2. **Skip spelling variants for `github.com`.** One entry catches a repository's `git@` and `https://` forms, with or without `.git` or a trailing slash. A `github` entry blocks the equivalent `git` URL, and the reverse also holds.

3. **Name repository URLs that get cloned.** Claude Code clones some `https://` URLs instead of fetching them, such as a bare `github.com` or `gitlab.com` repository URL. From v2.1.232, a `url` entry that names one prevents users from adding it. The comparison disregards `.git` and any ref the user appends after `#`.

4. **Optionally stop skills-directory plugins.** These are folders with a `.claude-plugin/plugin.json`. A `skills-dir` entry keeps them from loading from `~/.claude/skills/` and from a project's `.claude/skills/`.

```json
{
  "blockedMarketplaces": [
    { "source": "github", "repo": "untrusted-org/*" },
    { "source": "url", "url": "https://gitlab.com/untrusted-org/plugins" },
    { "source": "skills-dir" }
  ]
}
```

5. **Look for overlap with the allowlist.** Claude Code consults the blocklist first. Anything that appears on both lists stays blocked, so an allowlist entry can't make an exception to a block.